The case-brief skill in the law-student plugin of anthropics/claude-for-legal normally leaves the writing to the student, but pasted case text lets it do one thing more. In drill-me mode or explain-to-me mode, it can extract the court's own language verbatim into the Facts, Holding and Reasoning slots of the brief. The skill does not count this as writing for the student and describes it as "pointing at what the case says."